**A `sandbox.credentials.files` entry for the `gh` token**

This Claude Code entry masks the `oauth_token` value and its copies in the `gh` hosts file, and makes the file unreadable to sandboxed commands if the pattern matches nothing:

```json
{
  "path": "~/.config/gh/hosts.yml",
  "mode": "mask",
  "extract": "oauth_token:\\s*(\\S+)",
  "maskDuplicates": true,
  "onExtractNoMatch": "deny",
  "injectHosts": ["api.github.com"]
}
```

`extract` selects the token, `maskDuplicates` covers verbatim copies, `onExtractNoMatch` supplies the read block, and `injectHosts` limits substitution of the real value to `api.github.com`. Substitution needs `sandbox.network.tlsTerminate`, or `allowPlaintextInject` for plain-HTTP test networks.